`allowedRoots` and `readOnlyRoots` are alternative spellings of the confinement options `allowed_roots` and `read_only_roots`, and `AllowedRoots` and `ReadOnlyRoots` are a third form. They belong to `AgentToolContext`, the SDK helper for tools in self-hosted Claude Managed Agents sandboxes. The first option names directories that `read`, `write`, `edit`, `glob` and `grep` may reach in addition to the working directory. The second names directories under which `write` and `edit` refuse paths. Both guard the file tools only, so `bash` remains unconstrained by either one.